A group direct message in the Claude Tag API (beta, Claude Enterprise only) looks like a Slack channel: its Slack ID has the same form, and no field marks the difference. Claude's use in one sets it up as it would a channel, so it has an ID, is listed, and can be read. A setup request can't do that job and returns `400` for a group direct message that isn't set up. The error message of a rejected change is what identifies one.